Where the server itself evaluates a Claude Managed Agents tool call, the event reports the verdict both as a top-level string and inside a nested object, and the two always agree. A pause or a denial comes with a `reason_code` in the nested object, while a call judged safe and run shows just the nested type `allow`. This layout is the `evaluation` object under the `auto` permission policy, shown here for a denial:

```json
{
  "evaluated_permission": "deny",
  "evaluation": {
    "type": "auto",
    "evaluated_permission": { "type": "deny", "reason_code": "high_risk" }
  }
}
```